`server_tool_results`, a key of the `url_sources` parameter on the Claude API's web fetch tool, governs URLs from earlier web search or web fetch results. It accepts `"all"`, `"none"`, or an `"only"` or `"except"` filter, and its filters name `web_search` or `web_fetch`. `client_tool_results` takes those same four types. `user_input`, for URLs in user messages, allows just `"all"` or `"none"`.

```json
{
  "tools": [
    { "type": "web_search_20250305", "name": "web_search" },
    {
      "type": "web_fetch_20260318",
      "name": "web_fetch",
      "url_sources": {
        "server_tool_results": {
          "type": "only",
          "tools": [{ "type": "tool_reference", "name": "web_search" }]
        }
      }
    }
  ]
}
```